`docket-watcher`, the court docket monitoring template for Claude Managed Agents in Anthropic's anthropics/claude-for-legal repository, classifies filings heuristically, and its README warns about the consequence. When the agent misclassifies a filing, it can produce the wrong deadline rule. The README gives two examples: an administrative motion read as a dispositive motion, and a stipulation read as a discovery dispute. Its instruction to reviewers is: "Read the filing; do not trust the label."